Why would a 400 error appear on Amazon Bedrock right after a computer use agent switches from Claude Sonnet 5.5 or Claude Opus 5.5 to Claude Opus 5.6? One cause is the tool declaration. Both of those models take `computer_20251124`, while Claude Opus 5.6 refuses it on Bedrock. Changing the model ID alone is therefore not enough. Remove the earlier version's beta header, revise the agent loop to work with the toolset, and declare `computer_toolset_20260801` in place of the old tool.